**Which identity a federated Anthropic token acts as**

A token minted through an Anthropic federation rule acts as a service account when the rule's target `type` is `service_account`, and that `type` should be checked before any other target field is read. The account is identified by its tagged ID in `service_account_id`. Its display name as of the read appears in `service_account_name`, a field that writes ignore. Both belong to `target.service_account`, nested in the `target` attribute of the `anthropic_federation_rule` data source.

```hcl
data.anthropic_federation_rule.example.target.service_account.service_account_id
```